Marta runs quality control at a small bakery and wants a camera system that spots misshapen loaves on the conveyor. She has some photos and a little Python, but no map of the steps from pictures to a working detector.

The Ultralytics YOLO plugin in the Claude marketplace, at claude.com/marketplace/plugins/ultralytics-yolo, is aimed at this whole path. It provides agent skills for Ultralytics YOLO and Ultralytics Platform, and its listing covers model selection, dataset annotation, training, tuning, inference, export and deployment. Those stages match her project from labelling loaf photos through to running the finished model. She is also not tied to one way of working, since the skills span the Platform web UI, the Python package, and two command-line tools, `yolo` and `ul`. To get the plugin, she opens the listing and uses its "Add to Claude" button.